# Design note: defining a visual style once with Claude

**Goal.** Build several small personal tools with Claude that share one look. Claude can create trackers, organizers and goal systems as interactive apps right in a conversation, working from a description of their purpose and of the intended look and feel.

**Establishing the look.** Instead of spelling out an aesthetic from nothing, start with a picture. Upload a screenshot of an app you love and tell Claude, "Make it feel like this." The image is a richer reference than a written description alone.

**Adding motion and personality.** Intro animations, hover effects and a first-run setup screen move an app from prototype to something worth opening. On a bucket list app, one request to Claude can cover several of these touches:

- a first-time setup asking for name and birthday
- the name shown in the header, with age calculated and placed unobtrusively
- a completion animation in which the card explodes into hundreds of tiny dissolving particles that keep the card's colors

**Carrying the style forward.** Once the feel is right, the hard work of defining it is done, and Claude can apply it to a different tool. Two requests that do this:

> "Use this same design system for a reading list tracker"

> "Make me a gift ideas app with this exact visual style."